Being signed in to a site in a personal browser doesn't expose that login to Claude when a task runs in the panel beside a Claude Desktop conversation. Those logins reach Claude there only if the person decides to import them, which is done by importing cookies. The reason is that this panel, the built-in browser, is kept apart from the browser the person uses for themselves.